Storage figures are two byte counts on a usage event in Claude for M365, Anthropic's add-ins for Office apps. They appear when an operation on saved chat history fails, such as a read, a save, or a delete, and the browser reports its storage estimate. One count is how much the add-in has stored in the browser. The other is the most the browser lets it store. Both are unrounded and reflect the browser's own estimate.